**Can SDK retries be raised just for session calls in Claude Managed Agents (TypeScript)?**

Yes. Anthropic's reference custom tool loop, which needs `@anthropic-ai/sdk` 1.19.0 or later, derives a client with `withOptions` and keeps only its beta sessions namespace. Four methods on that object cover the whole loop: one sends events, one opens the live stream, one lists past events, and one fetches the session so its status can be checked.

```typescript
const sessions = client.withOptions({ maxRetries: 10 }).beta.sessions;

await sessions.events.send(session.id, { events: [event] }, { signal });
const stream = await sessions.events.stream(session.id);
for await (const past of sessions.events.list(session.id)) console.log(past.type);
const current = await sessions.retrieve(session.id);
```

Here `event` is the event being sent, wrapped in an `events` array, and `signal` is an `AbortSignal` that cancels the send.